**What exactly counts as "my app's domain" for Sign in with Claude? Is it taken from the callback URL, or somewhere else?**

It comes from the homepage, not the callback. For a Sign in with Claude OAuth app (in beta), the app's domain is the domain of the homepage that you set in the Claude Console. A domain here means a hostname with any leading `www.` dropped, so the homepage `https://www.example.com` gives the domain `example.com`.

That definition doesn't make `www.` harmless to edit later. On a live app, adding, removing, or changing the homepage's hostname, including `www.` or another subdomain, limits sign-in to test users until Anthropic approves it. Settle on the final hostname before you publish.